# The data retention exemption status in Claude API user profiles

When Anthropic has told a vendor that its end customers apply directly for zero data retention (ZDR), the vendor reads the approval from each customer's user profile. A user profile is the Claude API record that the vendor creates for an end customer and uses to attribute that customer's requests.

## Where the status lives

The value is nested under `programs`. For an approved end customer, the retrieved profile contains this:

```json
{
  "programs": {
    "efs": {
      "features": {
        "data_retention_exemption": {
          "status": "active"
        }
      }
    }
  }
}
```

Only `active` permits routing through the vendor's ZDR workspace. Every other value, as well as an absent status, means that the customer's requests stay in the workspace with 30-day retention.

## Two ways to miss it

The status can be absent because of how the request was made. The call that lists user profiles doesn't include it, so each profile has to be fetched individually by ID. In the Python SDK, that call is `client.user_profiles.retrieve(profile_id)`, and the result exposes `programs`. Betas are the second cause: some betas whose names begin with `user-profiles-` omit the status, so none of them should be sent with this request.

## Why one reading isn't enough

An `active` status can change, because Anthropic can withdraw an approval. Nothing fails when that happens, since a request through the wrong workspace comes back without an error. Vendors therefore re-read each status on a schedule and return any customer who has lost `active` to the 30-day retention workspace.